Claude for Outlook keeps approvals on the device, so these steps come before someone else uses it:

- Turn off "Always allow mailbox search" in Settings. Only mailbox search is cleared.
- Select "Ask before edits" in the permission mode menu, in the row with the + button at the message box.
- Select +, then "Connectors", and switch off each allowed connector. Its "Always allow" choice stays saved.
- If "Always allow on this device" was selected for work across open Office apps, turn off "Let Claude work across files" in Settings. Claude asks again after someone turns it back on.